**MDM only** is a label in the Claude Desktop configuration reference, and it marks one of two cases in which an extra key belongs in a Claude for Government device profile. The other case is when the Claude for Government documentation says to add the key. The limit exists because, after the app loads a user's configuration from Claude for Government, it ignores the profile's value for most keys other than the required ones (`bootstrapUrl`, `disableDeploymentModeChooser`, and `deploymentMode`). This holds even for a key with no matching setting on the portal's Config page.